Creating an agent once and then referencing it by ID for each session is possible directly on the Claude API, on Claude Platform on AWS, on Claude Models on Google Cloud (Anthropic managed), and on Amazon Bedrock, where some behavior differs. All four offer the capability in Beta. The interface behind it is the Managed Agents API, which supplies agent configurations for Claude Managed Agents.